**Full list of error codes for deleting an RBAC group's Claude Code managed settings?**

The endpoint `DELETE /v1/organizations/claude_code/managed_settings/rbac_groups/{rbac_group_id}` has four specific codes, each reported in `error.details.error_code` of the response body:

- `cmek_key_disabled` comes with HTTP status 400.
- `settings_history_limit_exceeded` also comes with HTTP status 400.
- `sandbox_egress_restricted` comes with HTTP status 403.
- `rbac_group_managed_settings_not_found` comes with HTTP status 404 and means the RBAC Group has no Claude Code managed settings.

General HTTP errors are possible in addition to these four. The endpoint belongs to the Claude Code Managed Settings API, which is in beta and available only to Claude Enterprise organizations.